**Authenticating a Zoom Team Chat bot**

Someone building a Team Chat bot for Zoom is directed to `examples/s2s-oauth-basic.md`, even though that file shows Server-to-Server OAuth. The `zoom-oauth` skill in the partner-built Zoom plugin (Anthropic's knowledge-work-plugins repository) explains the pointer as "Similar pattern, different grant type". Beyond the grant type, a bot needs scopes specific to chatbots. The flow that the skill names for this case, described in `concepts/oauth-flows.md`, is client authorization, or the chatbot flow.